# How long the mcpdo daemon keeps running

One open connection is enough to keep the mcpdo daemon in MCP Inspector v2 alive indefinitely, since no upper limit on its lifetime applies. Once the final connection has closed, it quits unprompted after roughly 60 seconds. You can check for a lingering daemon with `pgrep mcpdod`, which works because the process titles itself `mcpdod`. To end it sooner, send `SIGINT` or `SIGTERM`, or run the dedicated command:

```bash
mcpdo daemon stop
```